Yolanda, a solutions architect new to the Zoom plugin for Claude, notices folders of product-specific material inside it. She asks herself whether she is supposed to start by reading them.

She isn't. The Zoom plugin in `anthropics/knowledge-work-plugins` keeps the original Zoom product-specific reference library under `skills/`, and its README describes these as supporting references, not the primary entry surface. Eight folders are listed:

```text
skills/general/
skills/rest-api/
skills/meeting-sdk/
skills/video-sdk/
skills/webhooks/
skills/websockets/
skills/oauth/
skills/zoom-mcp/
```

Yolanda can begin with a slash workflow such as `/start`, which routes a Zoom app idea to the right product and build path, and turn to these deep references when she needs detail on a topic such as webhooks or OAuth.